# Worked example: rewriting a long document at `max` effort on Claude Fable 5.1

A developer needs Claude Fable 5.1 to rewrite a long manual in one request. The first decision is effort. The simplest course for long deliverables is `high`, the recommended starting point, with `xhigh` or `max` reserved for cases where a quality gain has been measured. Suppose this developer compared outputs and found such a gain at `max`.

The risk at that level is duplicated work: Claude Fable 5.1 may draft much of the manual while thinking and then write it out again as the reply, which adds delay and output tokens. Two steps address it.

**Step 1.** Set `max_tokens` high enough for thinking and reply together. The developer picks 64,000.

**Step 2.** Append a note to the end of the user message, filled in with the request's real `max_tokens` value:

```text
Everything produced in one reply, including any reasoning or drafting done before the reply, counts toward a single limit of about 64,000 tokens. If that limit is reached before the reply is finished, the person receives a cut-off response and has to start over. Composing an entire output or deliverable in full as reasoning and then again as a reply would double the length of the turn without improving the result, so don't do that.

Instead, when the person has asked for a long or effort-intensive deliverable such as a multi-section document, a large table or dataset, or a complete code file, spend extra effort on understanding the request, checking the inputs the answer depends on, settling the structure and other difficult decisions, and otherwise using the reasoning space to reason and the output space to write an output. Usually it is not needed to draft an output multiple times.
```

On prose and code requests, this note shortens the thinking considerably.